# `drawImage` and `drawWebView` Compared

The Zoom Apps SDK Layers API has two methods for content that is not a participant's video. This comparison follows the Layers API reference in the partner-built Zoom plugin in Anthropic's knowledge-work-plugins repository. `PixelValue`, used below, is the type that accepts `"Npx"`, `"N%"` or a raw number.

| | `drawImage` | `drawWebView` |
|---|---|---|
| What it places | A static image: background, overlay or border | The app's OSR (Off-Screen Rendering) webview |
| Options type | `DrawImageOptions` | `DrawWebViewOptions` |
| Resolves to | `DrawImageResponse` | `GeneralMessageResponse` |
| Content option | `imageData`, required | None |
| `x`, `y` | `PixelValue`, default `"0px"` | `PixelValue`, default `0` |
| `width`, `height` | Not among its options | `PixelValue`, default full rendering width and height |
| `zIndex` | Number, default `1` | Number, default `1` |

The two methods differ most in where their content comes from. An app hands `drawImage` its pixels on every call. With `drawWebView`, the content is fixed: the webview shows the app's home URL as configured in `zoomSdk.config()`. It is an off-screen rendering of the app itself, and the URL is not configurable. Its position and size options refer to the OSR target area.

They also differ in how an element is identified. Each `drawImage` call returns `{ imageId: string }`, and that ID is the handle that removes the picture:

```javascript
await zoomSdk.clearImage({ imageId: 'id-from-drawImage' });
```

A rendering context has only one webview, and multiple webviews are not supported.